**Serving `/.well-known/oauth-protected-resource/mcp` from an Express MCP server**

A protected Model Context Protocol (MCP) server publishes Protected Resource Metadata (PRM) so that clients can discover its authorization servers, and some older clients expect the authorization server metadata on the MCP server as well. In the MCP TypeScript SDK, one Express router handles both needs: `mcpAuthMetadataRouter` from `@modelcontextprotocol/express`. It receives the fetched authorization server metadata, the server URL and the supported scopes. With the URL below, taken from the protocol version 2026-07-28 example, the PRM path is `/.well-known/oauth-protected-resource/mcp`.

```typescript
const MCP_SERVER_URL = new URL("http://localhost:3000/mcp");

app.use(mcpAuthMetadataRouter({ oauthMetadata, resourceServerUrl: MCP_SERVER_URL, scopesSupported: ["mcp:tools"] }));
```